**Hi! I'm an organization "user" but also a Workspace Developer on our mobile team's workspace. The Create key dialog shows me ways to connect, not a key form. Lost!**

You're close. On the API keys page of the Claude Console, click **Create key**, and when the dialog first offers other ways to connect, click **Somewhere else**. Then set **Scope** to the mobile team's workspace. A member with the organization user role creates a Developer API key in a workspace where they are a Workspace Developer, Workspace Limited Developer, or Workspace Admin.

If **Create key** is missing or disabled, or the Console says you don't have permission, ask an organization admin. The admin can change your role, change the key creation settings, or create a service account key for your workload.